**Working with one user's membership in a workspace**

One membership is identified by a user ID and a workspace ID together, at the path /v1/organizations/workspaces/{workspace_id}/members/{user_id}. Fetching it (GET) or editing it (POST) gives a `BetaWorkspaceMember`, and ending it (DELETE) gives a `MemberRemoveResponse`. In the Anthropic Python SDK you pass `user_id` first and `workspace_id` as a keyword-only argument to `retrieve`, `update` or `remove` on the beta resource `client.beta.organization.workspaces.members`.

```python
# client: an Anthropic Python SDK client
member = client.beta.organization.workspaces.members.retrieve(user_id, workspace_id=workspace_id)
result = client.beta.organization.workspaces.members.remove(user_id, workspace_id=workspace_id)
```